Monthly API credits, which are included with the Claude Max and Ultra plans, are separate from usage credits. Usage credits are what let Pro, Max, and Ultra subscribers continue at pay-as-you-go pricing after reaching their plan's usage limits. Monthly API credits don't apply to usage credits in Claude, Claude Code, or Claude Cowork.